Media versions can be erased on request in a customer-held Enterprise Frontier Safeguards (EFS) S3 bucket, but slab versions cannot. For `slab/` and `safeguards-data/slab/`, lifecycle rules still remove versions, while the bucket policy refuses every permanent-delete request, because its deny names `Principal: "*"`. For `media/` and `safeguards-data/media/`, Anthropic's CloudFormation template provides a role that can hard-delete versions: `anthropic-efs-${RoleDigest}-media-erasure`, where RoleDigest is the stack's 20-character identifier. The action denied for slab data and granted for media is the same one, `s3:DeleteObjectVersion`.